`model`, in the beta Update Agent endpoint for Claude Managed Agents on Amazon Bedrock, takes an inference profile ID such as `us.anthropic.claude-sonnet-5-5`. Three kinds of value are refused with a 400 error:

- a Claude model name, such as `claude-sonnet-5-5`
- an ID with no geography prefix, such as `anthropic.claude-sonnet-5-5`
- an inference profile ARN (Amazon Resource Name)

A geography prefix is the leading part of the ID, such as `us.`, `eu.` or `global.`, that decides where the model runs.